An online tutoring service has a handler that starts processing its grading agent's job queue on every notification it receives. The developer wants the queue touched only when a session actually begins running.

For webhook-triggered self-hosted workers in Claude Managed Agents (beta), the relevant event type is `session.status_run_started`. Anthropic's sample Python handler verifies the payload, reads `event.data.type`, and returns early for anything else with HTTP status 200 and a body whose status is "ignored":

```python
event = client.beta.webhooks.unwrap(raw.decode(), headers=headers)
if event.data.type != "session.status_run_started":
    return {"status": "ignored"}, 200
```

The code that drains the work queue comes after this check, so no other event type reaches it. The type sits on the event's `data` object, which is why the path is `event.data.type`.